**Q: We have two teams with separate bundles. Can we connect the same authorization server to Claude Tag once in each? And how does the token reach our API?**

No. A token endpoint can be connected once in your organization, in one bundle. Clicking **Connect server** creates a connection in the bundle you chose under **Access bundle**, and the connection applies wherever that bundle applies.

The API hosts you entered appear on the connection under **Allowed hosts**. Agent Proxy, which performs the token exchange outside Claude's sandbox, attaches your server's access token as an `Authorization: Bearer` header to Claude's requests to those hosts.